**Q: New to open source here. In the agreement for Anthropic's Rust SDK, what counts as a "Contribution"? Only brand-new code?**

It is broader than new code. The Individual Contributor License Agreement v2.2 for the Anthropic SDK for Rust defines a "Contribution" as any original work of authorship, and it expressly includes modifications or additions to an existing work. The work must be intentionally submitted by you to Anthropic, PBC, either for inclusion in or for documentation of any of the products that Anthropic, PBC owns or manages. The agreement calls those products the "Work." An edit to an existing file or a piece of documentation can therefore be a Contribution, provided it is original and you submit it intentionally.